The note about writing speed that the API adds to the system prompt gives Claude Opus 5.6 an approximate figure for how fast it writes. It is short, and it reaches the model on requests that include no system prompt as well as on those that do. No request parameter turns it off. Developers aren't billed for its text, though the text does count toward the context window and toward any task budget.